For a ski resort's guest app, a developer is building a debug panel that logs what Claude looks for whenever it digs through the app's tool catalog during a streamed reply. The opening event names the call, but the search terms are missing from it.

When the tool search tool runs in a streamed Messages API response, the call arrives in two parts. A `content_block_start` event opens a block of type `server_tool_use`, with an ID beginning `srvtoolu_` and a name such as `tool_search_tool_regex`. The pattern follows in `content_block_delta` events as an `input_json_delta`, whose `partial_json` holds the JSON text.

```sse
event: content_block_start
data: {"type": "content_block_start", "index": 1, "content_block": {"type": "server_tool_use", "id": "srvtoolu_xyz789", "name": "tool_search_tool_regex"}}

event: content_block_delta
data: {"type": "content_block_delta", "index": 1, "delta": {"type": "input_json_delta", "partial_json": "{\"pattern\":\"weather\"}"}}
```

The panel should read the pattern from the deltas that share the block's `index`.